**Comparison: setting a Claude telemetry destination's workspaces in code or in the Console**

A destination receives OpenTelemetry spans from the Claude API for the workspaces that it covers. The coverage is first chosen when the destination is added, and there are several ways to set or adjust it.

**In code, at creation.** With admin credentials, the Python SDK sets the coverage in the `workspaces` argument. This call exports metadata only, for all workspaces:

```python
client = anthropic.Anthropic()

destination = client.organization.telemetry_destinations.create(
    endpoint_url="https://gateway.example.com/otlp",
    headers={"authorization": "Bearer YOUR_OBSERVABILITY_API_KEY"},
    traces={"content_mode": "metadata_only"},
    workspaces={"type": "all"},
)

print(destination.id)
```

Each covered workspace's spans leave Anthropic on delivery. The service that you chose then holds them under its own retention and access controls.

**In the Console, as an admin.** On the OpenTelemetry settings page (`https://platform.claude.com/settings/opentelemetry`), leave the **Workspace** filter on **All**. Click the destination, edit the **Workspaces** section, and click **Save**.

**In the Console, for one workspace.** A person with the organization's developer role and the Workspace Admin role in a workspace has a smaller tool. After setting the filter to that workspace, they open **More actions** in the destination's row to add or remove it. This applies to destinations set to **Selected**, the option that covers only chosen workspaces.

**On Claude Platform on AWS.** The Workspace Admin role doesn't exist in the Console there. Your IAM policy determines who can manage destinations and who can add or remove a workspace. Admin API requests go to `https://aws-external-anthropic.{region}.api.aws`, and each can include only workspaces of your AWS account in the Region that it is sent to.